A partner at a small private fund keeps her investor records in Juniper Square and has started using Claude for everyday work. She wonders whether Claude can reach that data so she can ask about her investors in one place.

The Juniper Square plugin is listed on the Claude marketplace at claude.com/marketplace/plugins/juniper-square. Its listing calls Juniper Square "the operating system for the private markets" and says the plugin lets users query and act on their data across investor contacts, fund offerings, positions, subscriptions, documents and more. That covers the records she has in mind, and it includes taking action as well as looking things up. To get it, she opens the Juniper Square page on the marketplace and selects "Add to Claude," which opens in a new tab.